`allowFrom` at the top level of the Discord plugin's `access.json` is an array of user snowflakes, written as strings, that are allowed to DM the bot. A snowflake is Discord's permanent numeric ID for a user. Its companion key, `dmPolicy`, decides what happens to DMs from senders who are not in `allowFrom`; `"pairing"` is one value. The plugin connects a Discord bot to Claude Code and is part of anthropics/claude-plugins-official.

```jsonc
"dmPolicy": "pairing",
"allowFrom": ["184695080709324800"]
```